A university's IT group runs four Claude models. Claude Haiku 5.5 sorts help desk tickets, Claude Sonnet 5.6 drafts course catalog text, Claude Opus 5.6 assists with code review, and the verified security unit uses Claude Mythos 5 for defensive cybersecurity work. One engineer keeps a spreadsheet of which models are still supported, filling it in by opening each model's overview in turn.

A single Claude Platform page can replace that round of visits. "Model deprecations" covers every Claude model, and it gives two kinds of information: lifecycle status, meaning where a model currently stands, and retirement commitments, meaning what has been promised about when it may be retired. Claude Mythos 5 illustrates the pair, with a status of "Active (verification required)" and retirement not sooner than June 9, 2027.

The engineer links the spreadsheet header to https://platform.claude.com/docs/en/about-claude/model-deprecations and checks all four rows against that page.